The `/case-brief` skill, part of the law-student plugin in Anthropic's claude-for-legal GitHub repository, tells Claude to set the depth of a case brief from the student's own recorded format. That format lives in the plugin's configuration file:

```
~/.claude/plugins/config/claude-for-legal/law-student/CLAUDE.md
```

The skill notes that preferences differ: some students want a one-line brief made of the rule plus the citation, and some want full treatment of the case. Its instruction on this point is short: "Match their format."